On his first week at the front desk of a physical therapy clinic, a receptionist finds two items waiting to be faxed: a note passing a patient to a specialist, and a form for an insurer. He asks himself whether the fax plugin that the clinic added to Claude is meant for papers like these.

It is. The Claude marketplace listing for Fax.Plus gives three examples of documents that users send with it: a signed contract, a patient referral and an insurance form. His two items match the second and third examples.

The listing says that, whichever of these a user is sending, Fax.Plus lets them manage fax communications directly from Claude without switching apps. Since the plugin sends faxes with attachments through natural conversation, he can ask in plain words to fax each document and then check its delivery status.